**Q: How do I let up to three tools run at once per session with the `ant` worker? And is "unlimited" possible?**

Both are controlled by `--max-concurrent-calls`, which caps how many tool calls of a session run at the same time in self-hosted Claude Managed Agents (beta). The default of `1` runs calls one at a time. A higher value runs them concurrently under the same rules as in the SDK, and `-1` turns the limit off.

```bash
ant beta:worker poll --max-concurrent-calls 3
```

That form works when the poller runs sessions in process. If `ant beta:worker poll` has an `--on-work` script, it ignores this flag. In that setup, pass the flag to the `ant beta:worker run` command that your script starts.